# How to check Claude Enterprise chat features against Anthropic's BAA

These steps apply once the Primary Owner of a Claude Enterprise organization has activated HIPAA compliance and accepted Anthropic's Business Associate Agreement (BAA). Standard Enterprise plans have no BAA coverage without that action.

1. **Start with the core features.** Chat, Voice, Web search and Research are eligible under the BAA.
2. **Note the limit on file creation and code execution.** The feature is eligible, but network access and external sites are excluded.
3. **Ask where each project lives.** Projects in chat are eligible. A project in another product is not covered, even when members of your organization can reach it.
4. **Ask the same about artifacts.** Eligibility applies to artifacts in chat only. Published artifact pages are not covered, and neither are artifacts in Cowork (local mode) or Code (local mode), even if they are accessible.
5. **List the integrations.** MCPs (Model Context Protocol servers) and Connectors, Enterprise Search (also called "Ask Your Org") and Claude in Chrome involve third-party data flows, which Anthropic's BAA does not cover.
6. **Record Skills separately.** Skills are available in Claude Enterprise but are not covered under the BAA.

Steps 3 and 4 depend on the surface as well as the feature name, so write the product next to each entry, for example "Projects (in chat)."